`UserRemoveResponse` is an object in Anthropic's organization Users API that describes a removed user. Its `type` field gives the deleted object type, which for Users is always `"user_deleted"`; that value is also the field's default. Its `user_id` field is a string holding the ID of the User.

```
UserRemoveResponse object
  type: "user_deleted"
  user_id: string
```